While testing an MCP server for a travel agency, Hana runs a tool that sends the user to a web page to finish a step. She needs to check how the server reacts when the user completes the step, refuses it, or backs out.

This kind of request is a URL elicitation: the server supplies a message and a link instead of a form. The MCP Inspector TUI, the Inspector's terminal interface, supports it and shows the message and URL in a full-screen dialog with four keys:

- `o` opens the URL in the browser, for http and https URLs only.
- `Enter` reports the step as done.
- `d` declines.
- `Esc` cancels.

Hana runs the tool three times. On the first run she presses `o`, finishes the page and presses `Enter`. On the second she presses `d`, and on the third `Esc`.